**Limits on custom patterns in the security-guidance plugin**

The security-guidance plugin for Claude Code accepts custom rules for its per-edit pattern check, the string match that runs when Claude writes to a file. You define them in `.claude/security-patterns.yaml` or its `.yml` or `.json` equivalent. The plugin loads up to 50 custom rules. It also skips any regex that looks prone to catastrophic backtracking, so a rule with such a `regex` value is not matched.